`mcpdo`, the experimental connect-once client for Model Context Protocol (MCP) servers, is a second bin inside the `@modelcontextprotocol/inspector` package. It becomes available through a global npm install of that package, or it can run uninstalled through `npx -p`:

```bash
npm install -g @modelcontextprotocol/inspector
mcpdo --help

# or without installing
npx -p @modelcontextprotocol/inspector mcpdo --help
```

Both `mcpdo help` and `mcpdo <command> --help` print the full, authoritative list of commands and flags.